`peer-video-state-change` is the Zoom Video SDK client event that the Zoom plugin's framework-integrations guide uses to drive video rendering. The guide says all frameworks should use this event-driven pattern: the app registers an async handler with `client.on`, and the handler receives a payload with `action` and `userId`.

```typescript
client.on('peer-video-state-change', async ({ action, userId }) => {
  if (action === 'Start') {
    const el = await stream.attachVideo(userId, VideoQuality.Video_360P);
    container.appendChild(el);
  } else {
    await stream.detachVideo(userId);
  }
});
```